**We're moving a self-hosted Managed Agents worker from `ant beta:worker poll` to the TypeScript SDK. The CLI always stopped nicely when our orchestrator killed it. Do we wire that up ourselves now?**

You do. The CLI poller reacts to SIGTERM and SIGINT on its own by draining in-flight work and then exiting cleanly. In TypeScript, `EnvironmentWorker` takes a `signal` option, and you connect it to both process signals through an `AbortController`:

```typescript
const ctrl = new AbortController();
process.once("SIGTERM", () => ctrl.abort());
process.once("SIGINT", () => ctrl.abort());

await new EnvironmentWorker({
  client,
  environmentId,
  environmentKey,
  workdir: "/workspace",
  signal: ctrl.signal
}).run();
```

Here `client` is an `Anthropic` client created with `authToken: environmentKey`. Since `.run()` is the always-on loop and continues until cancelled, aborting the controller is how it stops.